Seeing how a single Agentforce agent is declared means gathering seven kinds of parts: its planner, topics, actions, flows, Apex, prompt templates and NGA plugins. One skill collects these into a declared architecture snapshot and presents the result as a human-readable architecture document plus Mermaid output. Within the Claude marketplace plugin Agentforce ADLC, that skill is named `agentforce-architecture-analyze`.